**I'm new to writing Claude Code plugin commands. Mine takes a config file name, and I'm not sure what should happen if someone types a file that isn't there. What's the usual approach?**

The plugin-dev plugin's command-development reference has a file existence check pattern for this. The command first runs `test -f` on `$1`, the first argument, which prints `EXISTS` or `MISSING`. It then refers to the file as `@$1`, to be processed if it exists. When the file is missing, the prompt tells Claude to explain three things: the expected location, the required format and how to create the file.

```markdown
---
description: Process configuration file
argument-hint: [config-file]
---

Check file: !`test -f $1 && echo "EXISTS" || echo "MISSING"`

Process configuration if file exists: @$1

If file doesn't exist, explain:
- Expected location
- Required format
- How to create it
```